**A check that no script can express**

Elena, a data engineer, has been trying to write a shell script that decides whether Claude Code's work meets a loosely worded condition. Her pattern matching keeps growing and still misjudges borderline cases, because the question calls for weighing things up and has no fixed rule behind it.

Ordinary Claude Code hooks are user-defined shell commands that run at specific lifecycle points, and they suit deterministic rules. For decisions that require judgment, Claude Code offers two further kinds: prompt-based hooks and agent-based hooks. Both use a Claude model to evaluate the condition. Elena can keep shell command hooks for her mechanical steps, such as formatting files after edits, and hand the fuzzy condition to a prompt-based or agent-based hook in place of her script.